# Checklist: session metadata values that are easy to misread

Use this list when building a table of who ran each local session and how it was tagged. It applies to the Compliance API local session endpoints under `/v1/compliance/apps/sessions/local`, which report sessions on users' machines for Claude Enterprise organizations. Tags are user-set labels, such as a cost code, on Claude Code or Cowork sessions.

- [ ] **The email column isn't filled from the messages endpoint.** There, `user.email_address` is `null` for everyone, whether or not the account still exists. Join `session.user.id` against the list endpoint or `GET /v1/compliance/apps/sessions/local/{session_id}`.
- [ ] **`{}` is stored as "no tags reported", with no cause attached.** An untagged latest call yields it. So does a latest call made in a claude.ai project, an organization that isn't eligible for tags, or an organization using a customer-managed encryption key. Other cases may exist.
- [ ] **A failed request is never written as empty tags.** When the tags of one session can't be read, the API doesn't return a partial result: the full request comes back as a 503. Retry with backoff and leave the stored values alone meanwhile.
- [ ] **Stored tags are overwritten on each sync.** The `tags` object mirrors the latest retained Claude API call, so an edit becomes visible only once the session calls the API again.
- [ ] **Nothing waits for an Activity Feed event.** The feed has no record of tag changes on local sessions.
- [ ] **Polling windows overlap.** Set each run's `updated_at.gte` a few minutes earlier than the previous run's start time, and deduplicate the returned sessions on `id`.